**`/config key=value` and `/config --help` in Claude Code**

`/config key=value` is a Claude Code syntax, added in version 2.1.181, that sets any setting directly from the prompt. It works in interactive sessions, in print mode (`-p`) and in Remote Control. An example:

```
/config thinking=false
```

Version 2.1.183 added a companion command that lists all available shorthand keys for this syntax:

```
/config --help
```